A developer at a recipe site already has working code that asks Claude to write an allergen-free variation of one recipe. She now needs the same thing for 500 recipes, can wait a day, and wonders how much must be rewritten and how she will tell the replies apart.

A Message Batch on the Claude API sends the requests together, and little has to change. Each request in the batch must include two parts. The first is `custom_id`, an ID that she chooses and that comes back with the result, which shows the recipe that each reply belongs to. The second is `params`, the request itself, holding the same fields she already passes to `client.messages.create()`, such as `model`, `max_tokens` and `messages`. In the Python SDK, one request looks like this:

```python
from anthropic.types.message_create_params import (
    MessageCreateParamsNonStreaming,
)
from anthropic.types.messages.batch_create_params import Request

request = Request(
    custom_id="recipe-118",
    params=MessageCreateParamsNonStreaming(
        model="claude-opus-5-5",
        max_tokens=4096,
        messages=[{"role": "user", "content": "Rewrite this recipe without nuts: ..."}],
    ),
)
```